**We deployed an empty `managed-mcp.json`, but people using the Code tab in Claude Desktop still have their own servers. How do we close that?**

That is expected. In local Code tab sessions, MCP servers that users add to Claude Desktop continue to load even when `managed-mcp.json`, Claude Code's administrator-deployed server file, holds an empty map.

Blocking them takes an empty allowlist. Set these two values in the place where Claude Desktop reads your lists:

```json
{
  "allowedMcpServers": [],
  "allowManagedMcpServersOnly": true
}
```

There is one more condition: do not set `desktopMcpServersListScope` to `"off"`.